Summary statistics from an eval run are quick to scan, which makes it tempting to pick the next code change from them alone. For a Claude-powered app under iterative improvement, that shortcut is to be avoided: the next change should come from reading what actually happened in the transcripts. This preference for transcripts over pattern-matching on summary numbers is one of the points on which eval hill-climbing, launched by `/claude-api hillclimb`, takes a firm position.